**Q: Idle cleanup is off on our Docker Compose stack, so no session volume can be deleted when we upgrade self-hosted Claude Managed Agents from 0.16.x again. Am I missing anything?**

You are. Idle cleanup removes `/workspace` files after a session has been idle for a set time, but turning it off doesn't protect every volume during an upgrade. After a rollback to 0.16.x or earlier, upgrading again deletes the volumes of sessions that were:

- archived,
- deleted, or
- lost in a database restore.

This happens even with `CMA_SANDBOX_WORKSPACE_KEEP=0`. The volumes remain on disk while the old release runs, so copy them before you start the upgrade. For all other sessions, the upgrade returns files to `/workspace` as they were before the rollback.